**Before and after: two ways to tell Claude more about a tool**

A tool definition in the Claude Messages API can inform Claude through prose, in `description`, and through samples, in `input_examples`. This comparison shows which gap each one fills.

**Before.** A `get_stock_price` tool is described as "Gets the stock price for a ticker." Its `ticker` property is declared as `{"type": "string"}` with no description. That is too brief, and many questions about the tool's behavior and usage stay open for Claude.

**After.**

```json
{
  "name": "get_stock_price",
  "description": "Retrieves the current stock price for a given ticker symbol. The ticker symbol must be a valid symbol for a publicly traded company on a major US stock exchange like NYSE or NASDAQ. The tool will return the latest trade price in USD. It should be used when the user asks about the current or most recent price of a specific stock. It will not provide any other information about the stock or company.",
  "input_schema": {
    "type": "object",
    "properties": {
      "ticker": {
        "type": "string",
        "description": "The stock ticker symbol, e.g. AAPL for Apple Inc."
      }
    },
    "required": ["ticker"]
  }
}
```

The rewrite settles four points: the tool's job, the occasion for using it, the data it returns, and the meaning of `ticker`.

**Where samples come in.** Clear descriptions come first. Suppose the team later adds a tool whose input nests objects, has optional parameters, or depends on an exact format. Those are the tools that gain most from `input_examples`, since concrete valid inputs show Claude how to use them more effectively. The examples are placed in the prompt next to the tool schema, where Claude sees them as patterns for well-formed tool calls. They signal when to include an optional parameter, what format a value takes, and how to lay out a complex input.